**Using Claude with CJIS or IRS Publication 1075 data**

Agencies that handle criminal justice information (CJIS), federal tax information under IRS Publication 1075, or data with similar restrictions typically run Claude within an environment approved by their own security team. According to Anthropic, they usually do so with Claude for Government, with Amazon Bedrock in AWS GovCloud, or with Google Cloud Vertex AI with Assured Workloads. The reason Anthropic gives is that one of its other products lacks FedRAMP authorization, a certification for cloud services. That product is Claude Enterprise.